Automatic caching in a document-summary call, written with the Claude API TypeScript SDK, needs five fields. `model` selects `claude-opus-5-6`, `max_tokens` is 16000, `cache_control` turns on automatic caching of the last cacheable block, `system` carries the document, and `messages` carries the instruction. The variable `largeDocumentText` is a string with the document in it, for example 50KB of context.

```typescript
import Anthropic from "@anthropic-ai/sdk";

const client = new Anthropic();

const response = await client.messages.create({
  model: "claude-opus-5-6",
  max_tokens: 16000,
  cache_control: { type: "ephemeral" },
  system: largeDocumentText,
  messages: [{ role: "user", content: "Summarize the key points" }],
});
```